On Monday morning, a database administrator sees warehouse queries that ran over the weekend while her colleagues were offline. She suspects one of the team's scheduled jobs for Claude and wants to confirm it.

Claude Tag, Anthropic's product for using Claude in shared team channels, leaves two sets of records. It records every routine, memory write and network call made with agent credentials. Routines are what users set up to trigger the agent to act in certain situations, and agent credentials are those tied to Claude's own identity.

The second record sits in the tools themselves. Because Claude acts under its own service accounts, its actions also land in each connected system's own logs. She can look in the warehouse logs for the service account an admin provisioned for Claude, then compare those entries with Claude Tag's audit trail.